A contractor named Tomás is writing a small script that looks up one trace export target for a media company. His teammates call the target by its friendly label, and he has been pasting that label at the end of the URL.

The Claude API's Retrieve a Telemetry Destination endpoint, `GET /v1/organizations/telemetry_destinations/{destination_id}`, identifies a destination by ID. It has a single path parameter, `destination_id`, a string of the form `tdst_...`. A telemetry destination is the OpenTelemetry endpoint that an organization's spans are exported to. Tomás should store the value beginning with `tdst_` in `DESTINATION_ID` and let it fill the last segment of the path:

```bash
curl https://api.anthropic.com/v1/organizations/telemetry_destinations/$DESTINATION_ID \
    -H 'anthropic-version: 2026-10-21' \
    -H "Authorization: Bearer $ANTHROPIC_API_KEY"
```

The label comes back in the response as `display_name`.